Developers who need a high-quality prompt suited to a particular task can guide Claude to produce one. The Developer Console has a tool built for this purpose, named the prompt generator. Anthropic added it to the Developer Console on May 10, 2024, to help with creating prompts tailored to specific tasks.